`message.to_dict()` converts a response from the Anthropic Python SDK into a Python dictionary, and its companion `message.to_json()` converts the same response into a JSON string. Both are serialization helpers on the Pydantic models that the SDK uses for Claude API responses, so you call them directly on the returned object.

```python
from anthropic import Anthropic

client = Anthropic()

message = client.messages.create(
    max_tokens=1024,
    messages=[{"role": "user", "content": "Name three rivers"}],
    model="claude-opus-5-6",
)

data = message.to_dict()
json_str = message.to_json()
```